**When a chunk says too little on its own**

A fragment cut from a larger file frequently does not reveal what it belongs to, and an embedding built from that fragment alone carries the same gap. This is a known weakness of basic RAG (Retrieval Augmented Generation) pipelines. One fix is to ask Claude for a short note placing the fragment within its parent document, then to embed the note along with the fragment so the resulting vector holds more information. The Claude Cookbook guide of September 13, 2024 calls this method Contextual Embeddings.